A customer success manager at a software company is halfway through a channel debate about whether trial conversions dropped last month. She has never written SQL, so her habit is to file a ticket with the analytics team and wait while the conversation goes cold.

Claude Tag removes that wait when it is connected to the team's data warehouse. Anyone in the channel can ask for the number in the thread, with or without SQL skills, and the answer comes back in that same thread as a chart while people are still discussing it. She writes to @Claude in the thread and asks for trial conversions by week over the last two months. This route depends on the warehouse connection being in place.